**What do `connector_id` and `blocked` tell me on a Connector Request?**

Both fields appear on the Connector Request object that Approve Connector Request returns in the Claude Admin API's Connectors API, a beta for Claude Enterprise organizations only.

`connector_id` is the ID of the organization's Connector for that directory listing, prefixed `mcpsrv_`. It is filled in however the Connector was added, so a value doesn't imply that it came from an API approval. It is null while the organization has no Connector for the listing, including after it removed one.

`blocked` is a boolean. It says whether a Connector Request Block is set on the connector, which means that members cannot ask for it.